**Handling a bid that ignores the requested format**

Suppose a supplier replies with a lot price and says nothing about the quality clauses. The lot price is not turned into a unit price, the silence is not counted as agreement, each unsupplied field is entered in `fields_missing`, and a restatement is drafted. That is the "Map, never normalise" rule in Step 11 of the supplier-quote-request skill, part of the Claude for Manufacturing plugin. The step takes PDFs, emails, spreadsheets and pasted text alike into the single record shape from `shared/contracts/supplier-bid.md`, with provenance attached to every value.